**Questions and answers: whose tool call is it? (Claude Agent SDK structured outputs, TypeScript and Python)**

*I sent "Find all TODO comments in this codebase and identify who added them" with a JSON Schema. Which tools does the agent use?*

For this prompt it uses Grep to locate the comments and Bash to run the git commands that reveal blame information. It picks those tools on its own. Structured outputs work across such multi-step runs, and the findings from all steps end up in one schema-matching response.

*Why is `StructuredOutput` in the `tools` array of the system init message?*

It appears there because the schema was passed through `outputFormat` in TypeScript or `output_format` in Python. Claude Code then adds the tool, and the agent uses it to return the answer.

*Should my log print it next to Grep and Bash?*

No. Grep and Bash are steps the agent decided to take, while `StructuredOutput` is the delivery mechanism. An application that shows or logs tool calls should skip it.

*I filtered by name and still see leftover results. Why?*

`tool_result` blocks do not say which tool produced them. They carry only `tool_use_id`. Keep the `id` of each `StructuredOutput` call you skipped and drop the results whose `tool_use_id` matches. Keep all such ids, since a schema mismatch makes the agent call the tool again within the same query.

*Some TODO items came back with no author. Is that a failure?*

Not when the schema leaves `author` out of `required`. The agent omits optional fields it cannot fill, so test for them with `if (todo.author)` in TypeScript or `if "author" in todo:` in Python.